`skills/mcp-builder/reference/node_mcp_server.md` is a file in Anthropic's `anthropics/skills` GitHub repository, titled "Node/TypeScript MCP Server Implementation Guide". It belongs to the mcp-builder skill and explains how to build MCP (Model Context Protocol) servers with v1 of the TypeScript SDK, the package `@modelcontextprotocol/sdk`. A notice at the top limits its scope: it is meant only for projects that already depend on v1. Anyone starting a new server is directed to the v2 guide instead.